**Q: The starter multiagent config for Claude Managed Agents has `"workflows": {"type": "enabled"}`. Is leaving that line in all I need to do?**

Not quite. In the basic setup, where the agent's roster is just `{"type": "self"}`, dynamic workflows stay enabled, and the agent's `system` prompt should also say when to start a workflow run. A run handles work with many pieces, such as hundreds of documents, better than a roster of subagents does. One sentence is enough:

"When a request needs dozens of sources read, start a workflow run that reads them in parallel and combines the findings."

There is an exception. If the agent answers one question at a time and only delegates that question's reading to copies of itself, set `workflows: {"type": "disabled"}` and omit the sentence, unless a question spans hundreds of documents. Managed Agents is a beta feature.